Tomás, a data journalist on Claude Max 5x, has set a recurring calendar reminder to sign up each month for the allowance that pays for his scripted Claude runs. He is afraid that a missed month would leave his scraping summaries without funding.

He can delete the reminder. The monthly Agent SDK credit, which covers Claude Agent SDK and `claude -p` usage starting June 15, 2026, uses a one-time opt-in. An eligible user on a Pro, Max, Team, or Enterprise plan claims the credit once through their Claude account, and after that it refreshes automatically each billing cycle. For Tomás, that means $100 at the start of every cycle with no further action. The first claim is still his to make, and unused credit doesn't carry over between cycles.